An empty list from a channel lookup in the Claude Tag API can occur when the Slack channel is shared with an entire Enterprise Grid, because it might not be stored under a workspace's ID at all. To retrieve such channels, call List Slack Channels and set `slack_workspace_id` to the value beginning with `E` that also appears as their `slack.workspace_id`. That value is the Grid's own Slack org ID. The API is in beta and restricted to Claude Enterprise organizations.